**Q: I keep hearing about a finance version of Claude. Is it a separate chatbot that tells you what to buy?**

No. Claude for Financial Services is built for research and analysis, not investment advice. It is a solution that includes Claude Enterprise along with specialized capabilities for financial analysis. The idea is to give financial professionals direct access to essential data sources through one unified interface, so they can analyze markets, carry out research and make investment decisions from there. An analyst might use it to pull company data and study it, for example, but the product is not meant to act as an investment adviser.